Code built on Claude Managed Agents divides into a step that happens once and a step that happens on every invocation. The repeated step opens a session with `sessions.create(agent={type:..., id: ID})`, reading the ID from config, env or a database. That ID was stored earlier by the one-time step, which is `agents.create()`. The division exists because the agent persists between runs and is updated in place, a lifecycle summed up as create once, run many, update in place.

```
setup (once):    agents.create() -> store agent_id
runtime (each):  sessions.create(agent={type:..., id: ID})
```